# Handoff note: the sandbox worker in our AWS account

To the engineer taking over,

You are inheriting the environment worker for our self-hosted sandboxes in Claude Managed Agents (beta). The worker is the process that claims sessions from the environment's queue and runs the agent's tool calls on our infrastructure. We reach Managed Agents through Claude Platform on AWS, and that decides how the worker signs in.

**Ignore environment keys.** A worker on the Claude API authenticates with an environment key, generated in the Claude Console and exported as `ANTHROPIC_ENVIRONMENT_KEY`. Such a key doesn't work on Claude Platform on AWS, where the worker has to present the platform's own credentials. The same restriction applies on Claude Models on Google Cloud (Anthropic managed), should the team ever add a worker there.

**There are two valid sign-in methods.** The worker can use AWS IAM (SigV4), or it can use an API key generated in the AWS Console. Mind the word AWS in the second option, since it's easy to confuse with a key from the Claude Console.

**If you recreate the IAM principal that the worker runs as, restore both of its grants:**

1. Attach the managed policy `AnthropicSelfHostedEnvironmentAccess`.
2. Attach a policy that we write ourselves, granting two AWS Security Token Service (AWS STS) actions: `sts:GetWebIdentityToken` and `sts:TagGetWebIdentityToken`.

The second item is the easier one to lose in a rebuild, because the names of the two actions differ by a single prefix and neither is set up by attaching the managed policy alone. Check that both appear before you start the worker.